**Q: Any way to test screenshot capture and coordinate scaling one tool at a time in Anthropic's computer use demo?**

Yes, the tool debug panel does that. It is a small web UI included in Anthropic's computer use reference implementation, and you launch it with:

```
uvicorn debug.server:app --reload
```

From the panel you can exercise each tool individually: take a screenshot, capture click coordinates, type, scroll and zoom. Anthropic calls it useful for confirming that your capture pipeline and coordinate scaling are actually producing what you expect. It sits beside two other optional utilities, the trajectory viewer and the localization playground, which together help separate harness, screenshot and model problems.